**Q: I've run email campaigns for years. Am I right that the MailerLite plugin for Claude has separate tools for scheduling a campaign and for cancelling one?**

Yes. The MailerLite plugin in the Claude marketplace lists `schedule_campaign` and `cancel_campaign` as two distinct tools, and `delete_campaign` is a separate tool again. The full set of campaign tools has eight entries:

- `create_campaign`
- `get_campaign`
- `list_campaigns`
- `update_campaign`
- `delete_campaign`
- `schedule_campaign`
- `cancel_campaign`
- `get_campaign_subscribers`

These eight sit among the 24 tools on the MailerLite listing, next to the subscriber and group tools. According to that listing, you can build email and analyze campaign performance through natural language prompts once Claude is connected with MailerLite.